After dropping off the day's parcels, a seller of vintage maps has an export file from his carrier full of tracking numbers. Each one belongs to an Etsy order, and he wants them attached and the orders closed without pairing a number with the wrong buyer.

The `add-tracking` skill in the Order Management for Etsy plugin, listed in the Claude marketplace, is meant for this. It adds tracking numbers to Etsy orders or marks the orders as shipped, and it does so after the seller checks each match between number and order. The skill is intended for three cases: a seller pastes tracking numbers, has a carrier export, or asks to complete or close orders. The map seller's export is the second case. The plugin's listing says the seller approves every tracking number before it is sent.